A key you already use to log in to a server or cluster is enough to connect that machine to Claude Science (beta): make the connection over SSH from the Claude desktop app. No sandbox contains the shell commands on this kind of connection, which matches how the standalone Claude Science app behaved and differs from remote control, where code is sandboxed by default. Team and Enterprise plans have SSH enabled by default, though some organizations don't have access yet, and a separate SSH procedure applies to HIPAA organizations.